**Java dev here. `allowed_domains` doesn't look like a Java name. How is it spelled for Claude Managed Agents, and where do I set it?**

In Java it is `allowedDomains`. The web search and web fetch setting names in Claude Managed Agents (beta) vary by SDK language:

| Field | Java, PHP | C#, Go |
| --- | --- | --- |
| `allowed_domains` | `allowedDomains` | `AllowedDomains` |
| `blocked_domains` | `blockedDomains` | `BlockedDomains` |
| `max_content_tokens` | `maxContentTokens` | `MaxContentTokens` |
| `user_location` | `userLocation` | `UserLocation` |

You set them one time, on the `web_search` and `web_fetch` entries of the agent toolset's `configs` array, rather than on each request. C# and Go call that array `Configs`. The Messages API's `maxUses`, `citations` and `cacheControl` fields (Java spelling) are not available.